Users of a chat product might read Claude Opus 5.6 saying that an earlier refusal appears to have been a mistake. This can happen when the application reports the refusal, a response with `stop_reason: "refusal"`, to the model and continues the conversation. The way the refusal is described matters: phrasing it with the wording that Anthropic suggests makes these comments less frequent. The behavior is known as a disputed refusal.